Following an older blog tutorial, a hobbyist programmer named Wes looks for an example server it mentions and cannot find it among the current official ones. He wonders where it went and whether he should still build on it.

Older Model Context Protocol (MCP) example servers that have been archived are kept in the `modelcontextprotocol/servers-archived` GitHub repository, at https://github.com/modelcontextprotocol/servers-archived, so that is where he should look. These servers are no longer actively maintained and are provided for historical reference only. Wes can read the code there to understand what the tutorial did. For something current, he can turn to the official reference servers (Everything, Fetch, Filesystem, Git, Memory, Sequential Thinking and Time) in `modelcontextprotocol/servers`, or to the MCP Registry at registry.modelcontextprotocol.io.